A developer who tried Claude through Microsoft's platform during its early access period returns to it months later and cannot find the preview he remembers. He now sees two choices with similar names and wonders which one he used before.

Claude in Microsoft Foundry can be run in two ways: "hosted on Azure" and "hosted on Anthropic". The second is the one previously called the Foundry Preview, so his earlier work was on what is now named hosted on Anthropic.

Hosted on Azure runs in the customer's Azure environment, with Azure authentication, billing, governance and a US data zone. Hosted on Anthropic is for customers who need the full set of API features or a model that is not yet available on Azure.